**Q: I read somewhere that Claude Haiku 5.5 gives you only two modes, thinking on or thinking off. Is there really nothing in between?**

There is a finer control. The optional `effort` parameter on the Claude API trades response quality against speed and cost, and it is the better tool for that job on Claude Haiku 5.5 than turning thinking off. It works with adaptive thinking, the default mode in which the model determines when and how much to think.

The off switch still exists:

```
thinking: {"type": "disabled"}
```

One condition applies. On Claude Haiku 5.5 you can disable thinking only at `high` effort or below. For a latency-sensitive job such as routing, adjust `effort` first.